Claude Platform on AWS is an alternative way of using Claude on AWS. Anthropic operates it, and billing goes through AWS Marketplace. It is a distinct offering from Claude in Amazon Bedrock, which serves the Messages API on the `bedrock-mantle` endpoint and runs on infrastructure that AWS manages. The operator is the main point of contrast between the two.